**Q: An organization in our Claude for government tenant is actively using a seat tier that I want to take away. Can I just zero it out?**

Some preparation comes first. On the **Seats** page of the tenant admin portal, give that organization enough seats on a different tier. Next, ask its owners to move three things over to that tier:

- their group mappings
- the **New members start here** mark
- anyone who is still on the old tier

After that, set the old tier to 0 under the organization's name and click its **Save**. Skipping ahead while people remain seated fails, since a tier can't be reduced below the number of people seated on it in that organization.